Most OAuth scopes in an Anthropic RBAC Role's permission list appear in encoded form, because scopes routinely include `:` and `/`, which fall outside `[a-zA-Z0-9_-]`. Any scope with such characters, or one that collides with a reserved form, is server-encoded as a stable `{prefix}_{32-hex}` value, under the rule that also governs connector tool names in `tool_name`. The Anthropic Terraform provider (public beta) returns that value as `connector_scope.scope` in `anthropic_rbac_role_permissions`.